Four players at a virtual tabletop type their actions to an AI game master at nearly the same moment. The developer wants each action grayed out until the game master gets to it, and has been guessing at that moment from whenever the next reply arrives.

Claude Managed Agents reports it directly. On the session's event stream, a `user.message` has `processed_at` set to `null` while it is queued behind earlier events, then reappears with an ISO 8601 timestamp once the agent processes it. In the TypeScript SDK:

```ts
for await (const event of stream) {
  if (event.type === 'user.message') {
    if (event.processed_at == null) onQueued(event.id)
    else onProcessed(event.id, event.processed_at)
  }
}
```

`onQueued` and `onProcessed` are the app's own functions: one grays the action, the other marks it acknowledged. The same check works for anything the client sends, but `user.define_outcome`, `user.custom_tool_result` and `user.tool_result` arrive with `processed_at` already populated.